# Reference card: defaults and validation in the `multiagent_20261001` block

A Claude Managed Agents agent (beta header `managed-agents-2026-04-01`) describes how it uses other agents in its `multiagent` field. On the `multiagent_20261001` type, which Amazon Bedrock doesn't accept, the block has three members: `workflows` (background runs of many agents in phases), `subagents` (direct delegation), and `advisor` (a model the agent consults mid-turn).

| Setting | Value if omitted on create | What it controls |
|---|---|---|
| `workflows` | enabled | Whether the agent can start workflow runs |
| `workflows.inline_agents` | `{"type": "enabled"}` | Whether a workflow can define its own agents |
| `subagents` | enabled | Whether the agent can delegate |
| `subagents.inline_agents` | `{"type": "enabled"}` | Whether the agent can also delegate to agents it defines itself |
| `advisor` | disabled | Whether the agent has an advisor |

**The roster.** `subagents: {"type": "enabled", "predefined_agents": [...]}` lists the agents available for delegation. You may leave the list out, and it holds 20 agents at most.

**Two rules that return a 400.**

1. With `workflows.inline_agents` set to `{"type": "disabled"}`, the workflow can no longer define agents, so `workflows.predefined_agents` must contain one agent or more.
2. With `subagents.inline_agents` set to `{"type": "disabled"}`, the agent is limited to its roster, so `subagents.predefined_agents` must contain one agent or more.

**Where the advisor goes.** Add `advisor: {"type": "enabled", "model": ...}` as a member of the same block. On this type, a `{"type": "advisor"}` entry never belongs in `subagents.predefined_agents`.

**Reading a minimal block.** An agent created with only `{"type": "multiagent_20261001"}` can start workflow runs, can delegate to agents it defines, and has no advisor.